Firewall alerts and login records at a ferry booking company already flow into one log-monitoring console, but sign-offs on the security controls of its Claude organization reach that console only when someone pastes in a screenshot. The developer who runs the console wants them to arrive as data.

On Claude Platform these sign-offs are attestations, kept on the Security posture page. Changes to them are logged as activities in the Activity Feed, which is available through the Compliance API. The activity type is `org_security_control_attestation_updated`, and such activities can be ingested into a security information and event management (SIEM) system like the ferry company's console. Each one names the control in `control` and the kind of change in `action`. The feed does not record every change, so the console should not treat a quiet period as proof that nothing happened.